A key figure on a slide can be set as a big number at 60-72pt with a small label underneath, a format called a large stat callout. Before/after states, pros and cons, or side-by-side options fit into comparison columns, and a sequence fits a timeline or process flow drawn with numbered steps and arrows. These three data display ideas are offered to Claude by the pptx skill, Anthropic's presentation skill in the anthropics/skills GitHub repository.